**Q: We run Claude Code with telemetry turned off, and since early November auto mode keeps asking me about calls or denying them. Did something break?**

This is probably a deliberate change. Claude Code 2.1.319, released November 6, 2026, changed auto mode for setups with telemetry or feature flags off, including setups behind LLM gateways. Calls that the server can't check are asked about or denied, and auto mode no longer falls back to Claude Code's built-in classifier for them.

To keep using the built-in classifier, set this environment variable:

```bash
export CLAUDE_CODE_AUTO_MODE_SERVER=0
```

The change left Bedrock, Vertex and Foundry as they were, so it doesn't explain new prompts on those platforms. Run `claude --version` to confirm which version you have installed.